**Timeline of one matter's hold in `litigation-legal`**

The `/legal-hold` skill belongs to the Litigation Counsel plugin (`litigation-legal`) in Anthropic's repository anthropics/claude-for-legal. It drafts hold notices as .docx files, keeps the `legal_hold` fields of `_log.yaml` current, calendars the next refresh, and can report on holds as well as issue, refresh and release them.

**At the start of a run on a matter.** Context is loaded from `~/.claude/plugins/config/claude-for-legal/litigation-legal/`. The log row, with legal_hold fields and status, comes from `matters/_log.yaml`. The counterparty, facts and key custodians (drawn from internal_owners) come from `matters/[slug]/matter.md`. House style comes from `CLAUDE.md`: the pointer to the hold template, privilege marking and escalation norms.

**At first issuance.** The notice is an external deliverable, sent to the custodians who must preserve material. For that reason the skill tells Claude to leave off the header `PRIVILEGED & CONFIDENTIAL — ATTORNEY WORK PRODUCT — PREPARED AT THE DIRECTION OF COUNSEL` and to use the template's attorney-client marking. The correct marking should be confirmed for the jurisdiction and matter.

**At each refresh.** With `--refresh`, Claude is to capture any changes to scope or custodians and draft the notice's next version. Custodians who have departed are flagged, and both `last_refresh` and `next_refresh` are updated.

**At release.** With `--release`, the inputs are the release date and a retention instruction. A release notice is drafted and the `released:` field is set.

**Before any write.** The user is shown the draft notice and the log diff, and the skill requires confirmation before writing.